**Q: Claude says "Still waiting for available capacity — your request is queued and will start automatically." I forgot a detail. Start a new thread with the full request?**

Don't. That Claude Tag message means your session already exists and is waiting for compute to run it. Add the missing detail as a reply in the same Slack thread, where replies are picked up automatically. Opening a new thread doesn't get you ahead: it only queues a second session behind the first. This advice holds whether your organization's sessions run on an Anthropic-hosted environment or a self-hosted one, although the reason for the wait differs between the two.